A clinic student handed an AI-built memo outline is told at the very top not to delete its bracketed blocks as if they were placeholders. Each `[RESEARCH NEEDED]` block (law still to be found) and each `[STUDENT ANALYSIS]` block (application still to be written) is a prompt, and filling it in is when the thinking happens. That message sits under the heading "AI-ASSISTED SCAFFOLD — THE ANALYSIS IS YOURS TO WRITE", the opening banner in the template of `/legal-clinic:memo`, from the legal-clinic plugin of Anthropic's claude-for-legal GitHub repository.